After eight years of writing firmware for irrigation controllers, an engineer moves to a team that is adding Claude to a farm management dashboard. He has been learning from scattered forum threads and half-remembered blog posts, and he keeps finding gaps because nothing he reads comes in any order. He would like to be taught in sequence, one step after another.

Anthropic's Courses are the learning resource for that. They offer step-by-step lessons on building with Claude, which suits a person who wants a guided path more than a pile of references. The address is:

https://academy.claude.com/courses

The courses live on `academy.claude.com`, a different host from the `platform.claude.com` site that carries the Claude Platform documentation. He goes to that address, picks a course, and works through its lessons in order.